The phrases "where are we on", "deal status", "process update", "deal pipeline", "weekly deal review" and "deal tracker" are all declared triggers for one skill in Anthropic's investment-banking plugin (GitHub repository anthropics/financial-services). That skill is deal-tracker, intended for someone who manages a book of business, follows process milestones or gets ready for weekly deal reviews. The same plugin's command table includes `/deal-tracker` as well.